Hannah is a graduate student who maintains analysis scripts alone. She has finished a branch and wants a second opinion on it, but she doesn't belong to any company account and assumed that Claude's reviewing was reserved for businesses.

The `/code-review` command in Claude Code fits her case. She starts the review herself by running the command on her branch:

```
/code-review
```

The review runs in her Claude Code session, and the command is available to anyone on any plan.

The similar name causes confusion with Code Review, a separate feature that reviews GitHub pull requests on Anthropic infrastructure. Code Review needs an organization on a Team or Enterprise plan, and an Owner or Claude Ship admin has to turn it on. The `/code-review` command has no such plan requirement, so Hannah can use it on the plan she has.